A process that should serve a single claimed work item, with no polling of Anthropic's work queue, has a dedicated entry point in Claude Managed Agents self-hosted sandboxes. You also need no filter of your own for non-session work items, since this entry point ignores and force-stops them itself. It belongs to the SDK's `EnvironmentWorker` class and is named `.handle_item()`, with `.handleItem()` and `.HandleItem()` as the forms in other SDKs.